**Q: My dev box has no network access, so I can't look up releases. What pin do I write for `anthropic` 1.x?**

Use `>=1,<2` as the specifier for the `anthropic` Python package:

```
anthropic>=1,<2
```

The range accepts any 1.x release and excludes both 0.x and 2.x. The upper bound matters because 1.x sends API version `2023-06-01` and 2.x sends `2026-10-21`.

This is the fallback for when published releases can't be checked, so flag the pin as unverified in your upgrade notes. With network access, the normal route is to run `pip index versions anthropic`, confirm that a 1.x release is published, and use the newest one.